Your key management service (KMS) holds the key, and Claude holds a record pointing at it. That arrangement means there are two places where something can be removed, and the results differ. Taking the record out of Claude is one action, permitted only when no workspace, archived or not, uses the key. Destroying the key in your KMS is another, after which Anthropic can't recover the protected data. This split is how Claude's customer-managed encryption keys (CMEK) feature works.